Biscuit the beagle's adoption page describes a shy tabby cat. The animal shelter's developer had Claude write pet bios in bulk from Java, then paired the first answer with the first pet, the second with the second, and so on.

The Message Batches API returns results in any order, so a result's position says nothing about which request produced it. The link is the custom ID, a label attached to each request at submission. In the Java SDK it is set with `.customId(...)` on `BatchCreateParams.Request.builder()`, and it comes back as `response.customId()`.

```java
BatchCreateParams.Request.builder()
    .customId("pet-biscuit")
    .params(BatchCreateParams.Request.Params.builder()
        .model("claude-opus-5-6")
        .maxTokens(16000L)
        .addUserMessage("Write an adoption bio for Biscuit, a playful beagle")
        .build())
    .build();

// later, for each result:
String id = response.customId(); // "pet-biscuit"
```

The shelter's code should find the pet record by that ID and drop the index counter entirely.